**Switching one terminal from an API key to an admin OAuth token** *My project's env file always loads `ANTHROPIC_API_KEY`. For one Admin API task I need the `org:admin` token. Does exporting it override the key?*

It doesn't. Anthropic's default SDK client and the `ant` CLI read both Admin API credentials from the environment on their own: the API key from `ANTHROPIC_API_KEY` and the `org:admin` OAuth token from `ANTHROPIC_AUTH_TOKEN`. With both present, they choose the API key. Clear the key in that shell, assuming you already logged in under a profile named `admin`:

```bash
unset ANTHROPIC_API_KEY
unset ANTHROPIC_BASE_URL   # otherwise a proxy or gateway named there gets the admin token
export ANTHROPIC_AUTH_TOKEN=$(ant auth print-credentials --profile admin --access-token)
```

These tokens are short-lived, so repeat the export after a 401.